Cleanup code for async tools on the Claude Messages API normally has to answer a `wait` call that was left open in the last stored response. Anthropic's example Python async tool loop never meets that case. While it postpones the reply to `wait`, the response containing the call isn't part of the conversation history, so an error or a stop during the hold leaves nothing to answer. The rule behind this is deferred storage: a response enters `messages` only once each of its calls has a result.